**Linked workspace (Enterprise Frontier Safeguards, Claude Platform)**

A linked workspace is a Claude Platform workspace tied to one customer's user profile. It is one of three things a platform configures to use a customer's own bucket and key with Enterprise Frontier Safeguards (EFS); the bucket and the key are the other two. When the customer uses a key, no request, including a test request, should go through the linked workspace until that key is attached. EFS can't be turned on for a workspace on Legacy zero data retention (Legacy ZDR), so that customer needs a new linked workspace, with their traffic moved to it.